**Q: Can I keep one base YAML body for `ant beta:agents create` and tweak it per environment with flags? What happens when both set the same thing?**

You can, because the `ant` CLI for the Claude API merges the stdin body with the flags. For a top-level scalar or array field set in both places, the flag wins:

```sh
ant beta:agents create --name "Staging Agent" < base.yaml
```

Here `--name` overrides `name` in `base.yaml`. Arrays need care: a single `--tool` flag replaces the body's entire `tools` array and doesn't append to it, so list every tool you want as flags or leave the array to the body. Object fields such as `model` belong in one place only, since the winner can depend on the `ant` version.